**Q: What goes in "How to Apply"?**

Very little, according to the Job Post Structure Guide, the reference file that the job-post-builder skill in Anthropic's Small Business plugin uses for every job post. The guide's instruction for this section is "One clear sentence. Link or email. No hoops." In practice the section is a single sentence that points the candidate to a link or an email address, without extra steps to work through. How to Apply is the last of the guide's seven recommended sections.